Seventy-five formulas, three tables of 25 cells, make up the sensitivity analysis, and each one works out the implied share price afresh for the pair of assumptions on its row and column. A nested Python loop with openpyxl writes them, as in this pseudocode for discount rate (WACC) against terminal growth:

```python
for row_idx, wacc_value in enumerate(wacc_range):
    for col_idx, term_growth_value in enumerate(term_growth_range):
        formula = f"=<DCF recalc using {wacc_value} and {term_growth_value}>"
        ws.cell(row=start_row+row_idx, column=start_col+col_idx).value = formula
```

Skipping this step or leaving placeholder text is forbidden by the dcf-model skill, the discounted cash flow builder in Anthropic's anthropics/financial-services GitHub repository.